# Worked example: rearranging a week with Claude Duet for Mac

Dana is on a Max plan in the United States, so she can use Calendar and Reminders in Claude Duet for Mac, a feature of Pro, Max, and Ultra plans in that country. She has allowed it, which lets Claude read, add, change, and delete events and reminders on her Mac. In Settings > This Mac, which controls whether Claude asks first, she chose Always.

**Sharing the schedule.** A new timetable is open in another app. Dana clicks "+", chooses "Take Window Screenshot," and picks that window. The picture uploads at that moment, and Claude sees it when she sends it. For a file, she would attach it, drop it in, or open it with the app.

**Talking it through.** She tells her housemate that a call is starting, because nearby speech can be saved in the chat. Then she presses Control-Command-T ("Talk with Claude" does the same) and switches to another app. The call keeps listening there for up to an hour, or less if nobody speaks. When she asks for a new reminder, Claude may act without her clicking "Send." On Enterprise plans and in some organizations, a request heard from another app waits for "Send."

**Where Claude still asks.** Dana wants to move a meeting that has invitees, and Claude asks first despite Always. The same holds for deleting, changing more than five items at once, and changing a whole repeating series. Claude can also ask when the chat isn't on screen, such as for a message from her phone.

**Ending.** She locks the Mac, which ends the call. Closing the window would not have ended it.